**I want only the sessions from version 2 of one of my agents. Is `agent_version=2` enough when listing Managed Agents sessions on Amazon Bedrock?**

Not by itself. On the beta List Sessions endpoint for Amazon Bedrock (`GET /anthropic/v1/sessions`), `agent_version` only applies when `agent_id` is also set in the same request. Use `agent_id` to keep the sessions created with a given agent, then add the integer `agent_version` to narrow them to one version of that agent:

```
GET /anthropic/v1/sessions?agent_id=agent_011CZkYpogX7uDKUyvBTophP&agent_version=2
```

To filter by agent without picking a version, send `agent_id` alone. Both query parameters are optional.